Searching across healthcare entities, seeing how one entity relates to another, and analyzing in-network rates across service categories are all tasks that a single Claude Marketplace plugin covers. Each of them draws on the proprietary healthcare pricing data of Turquoise Health. The plugin that brings these search, relationship and rate-analysis abilities to Claude is called Turquoise.